Every new backend hire at Ingrid's company works through a wiki checklist of four Claude Code plugins, installing them one by one and often missing one. Ingrid leads the platform team and wants a single step.

She can publish a bundle: a plugin whose manifest contains a `name` and a `dependencies` array listing the curated set. A plugin manifest needs only `name`, so this counts as a valid plugin. Her `.claude-plugin/plugin.json` looks like this:

```json
{
  "name": "backend-standard",
  "version": "1.0.0",
  "description": "Standard plugin set for backend engineers",
  "dependencies": [
    "secrets-vault",
    "deploy-kit",
    { "name": "db-migrate", "version": "^3.0" },
    "oncall-runbook"
  ]
}
```

Once `backend-standard` is in the internal marketplace, a hire runs one `claude plugin install` instead of installing each plugin separately. The team can publish other role-specific bundles the same way.